Which metrics matter for a private equity target depends on how it earns revenue. A usage-based company is read through consumption trends and expansion patterns instead of traditional annual recurring revenue (ARR) metrics, and transaction or usage-based models are measured by take rate, volume trends and revenue per transaction. Renewal rates, upsell and contract value fit recurring services, while cohorts, net retention and ARR fit SaaS or subscription. A hybrid is split by revenue stream. Matching metrics to the revenue model is the first step Claude is told to take in `unit-economics`, a skill in the private-equity plugin of Anthropic's anthropics/financial-services repository.